**Choosing a context for keys that control the mods' strip**

Mods in Claude Code place their buttons, input fields and selects in one shared strip, known as the band above the prompt. Collapsing that band or moving focus into it is bound under `Chat`, using `abovePrompt:toggle` and `abovePrompt:focus`. For every other above-prompt action, the governing context follows keyboard focus within the band or a pane. When the band itself or one of its buttons is focused, for instance, that context is `AbovePrompt`.

```json
{
  "bindings": [
    { "context": "Chat", "bindings": { "ctrl+e": "abovePrompt:focus" } }
  ]
}
```